A developer building a recipe-planning service in Rust wants to add a hosted Claude agent. She has started writing a small wrapper that attaches a beta header to every request, because she assumes a beta feature requires one from her.

The wrapper is unnecessary. In the Anthropic Rust SDK, the methods for Managed Agents, a beta feature of Claude Platform, live under `client.beta()`. Agents are reached through `client.beta().agents()` and environments through `client.beta().environments()`. These methods add their beta header themselves, so her code never sets it.

```rust
use anthropic::types::beta::agents::AgentCreateParams;

let params = AgentCreateParams::builder()
    .name("Recipe Planner")
    .model("claude-opus-5-6")
    .build();
let agent_id = client.beta().agents().create(params).await?.id;
```

Here `client` is her SDK client. The call contains no header handling, and the same holds when she creates an environment with `client.beta().environments().create(params)`.